**Does our district have to set up Claude for Teachers before any of our staff can use it?**

No, there are two routes into Claude for Teachers, Anthropic's free offering for verified US K-12 educators.

On the individual route, an educator verifies with a school email address and personally accepts the K-12 terms.

On the school or district route, an authorized administrator sets up a free Claude Enterprise organization. Teachers then join through the district's single sign-on. The school or district accepts the K-12 terms one time on behalf of everyone, and that acceptance covers the data processing agreement (DPA). Public schools and districts accept the Public Sector Addendum as part of it too.